A gameplay programmer named Tobias works in a studio whose code lives in Perforce, where files in his workspace are read-only until he opens them for editing. He worries that his coding assistant will write straight over a file he never opened, without telling him.

Claude Code 2.1.98 added an environment variable for this: `CLAUDE_CODE_PERFORCE_MODE`. When it is set, Claude Code's three file-changing tools, Edit, Write and NotebookEdit, fail on a read-only file instead of silently overwriting it. The failure carries a hint to run `p4 edit`, Perforce's command for opening a file for editing. Tobias sets the variable before starting Claude Code, and an attempt to change a read-only file then ends in a visible failure that points to the missing step. The behavior applies only when the variable is set.